**Client-side fallbacks middleware (Anthropic C# SDK)**

The client-side fallbacks middleware is a client feature that was added to Anthropic.Vertex, the Anthropic C# SDK's package for Claude on Vertex AI, in version 0.5.0 on 2026-06-09. It handles fallbacks in the client rather than on the server, and it is intended for API providers that do not support server-side fallbacks.